`Transferclipsowner` and `Transfertaskstatuscheck` are the two operations under the Transfer tag of the Zoom Clips API, according to the Clips reference in the partner-built Zoom plugin for Claude. `Transferclipsowner` transfers the owner of clips through a POST request. `Transfertaskstatuscheck` checks the status of a transfer task, identified by the `{taskId}` placeholder in its path.

```
POST /clips/transfers            # Transferclipsowner
GET  /clips/transfers/{taskId}   # Transfertaskstatuscheck
```